**Privacy guardrails in Claude smart reports**

The privacy guardrails are two fixed protections built into smart reports, the Claude Enterprise feature that analyzes how a team uses Claude. The first guardrail blocks custom questions about restricted topics, such as health, union activity, or personal life. The second limits sessions that Claude identifies as involving a restricted topic to aggregate analysis, so the report shows no summary for them. Both guardrails are always on, and they can't be turned off. Smart reports themselves are off by default and must be turned on in the organization's settings.